API keys are one authentication method on Claude Platform among several. With this method, a developer creates a key and sets it as an environment variable for the current shell session, and both the SDK and the `ant` CLI read that variable automatically:

```bash
export ANTHROPIC_API_KEY="sk-ant-..."
```

The platform accepts other methods as well. A developer can sign in with the CLI, use App Attest, or set up Workload Identity Federation, so creating a key is a choice and not a requirement for calling the Claude API.